**Starting a Claude Managed Agent on a single deliverable**

When the job is to produce one checkable thing, say a CSV with a numeric `price` column per SKU, the work can be graded against explicit criteria. Claude Managed Agents does this with a rubric: the harness keeps iterating and grading until it passes. A session starts with exactly one kind of kickoff, so `user.message` is not added alongside. For one-deliverable jobs, the default is `user.define_outcome` plus the rubric.